**Same 200-page manual, hundreds of questions a day**

*Each request resends the manual with citations on. Where does the cache marker go, and can I cache the returned citations too?*

Mark the document itself. With prompt caching on the Claude API, `cache_control` belongs on the top-level document block, next to the citations setting. The citation blocks in responses can't be cached directly. With the Python SDK:

```python
client = anthropic.Anthropic()

response = client.messages.create(
    model="claude-opus-5-6",
    max_tokens=1024,
    messages=[{
        "role": "user",
        "content": [
            {
                "type": "document",
                "source": {"type": "text", "media_type": "text/plain", "data": manual},
                "citations": {"enabled": True},
                "cache_control": {"type": "ephemeral"},
            },
            {"type": "text", "text": "How do I reset the device?"},
        ],
    }],
)
```

The document has to reach the minimum cacheable length. Later requests that send the same manual benefit from the cached content, and answers can still carry citations.